**Can I get EFS first and turn on HIPAA readiness in the same organization afterward, to get around the ordering problem?**

Reversing the order doesn't work, because the conflict runs both ways. An organization with HIPAA readiness already on can't get Enterprise Frontier Safeguards (EFS, in beta). Going the other direction, Anthropic grants EFS access only when it has a record that the organization doesn't process protected health information (PHI), and that record rules out HIPAA readiness for the organization. On Claude Platform on AWS, EFS isn't a HIPAA-eligible service and isn't covered under a Business Associate Agreement, so never send PHI to a workspace that uses it. Workloads with PHI belong in a separate organization with HIPAA readiness turned on.